Three similar names can appear in the timeout code of a Python project that calls the Claude API, and only two of them are safe with `anthropic` 1.0 or newer. The unsafe one is `httpx.Timeout` imported from the `httpx` package, which is refused or breaks at request time. The two safe ones are in fact a single class: the SDK is built on `httpx2`, and what it exposes as `anthropic.Timeout` is `httpx2.Timeout`.

```python
import anthropic

client = anthropic.Anthropic(
    timeout=anthropic.Timeout(60.0, read=5.0, write=10.0, connect=2.0),
)
```